**One ticket-search tool on, the rest of the server off**

An app that answers "List my open tickets" needs just `search_tickets` from its MCP server. Through the Claude API's MCP connector (beta, called in Go with `client.Beta.Messages.New`), it disables the server's tools as the default and then enables that one by name. The default uses `BetaMCPToolDefaultConfigParam`, the exception uses `BetaMCPToolConfigParam`, and both are set on `BetaMCPToolsetParam`:

```go
DefaultConfig: anthropic.BetaMCPToolDefaultConfigParam{Enabled: anthropic.Bool(false)},
Configs: map[string]anthropic.BetaMCPToolConfigParam{
    "search_tickets": {Enabled: anthropic.Bool(true)},
},
```

This arrangement is called allowlist mode.